A small team runs a code-review assistant built on Claude. Anthropic sometimes flags activity and sends it to them for review, and one engineer checks for these by hand whenever she remembers. After a long weekend, she realizes several days of the response window could pass before anyone looks.

What she needs is the Safety Cases API on Claude Platform. A Safety Case is what Anthropic sends to an organization for review, and the team has 7 calendar days to notice it, investigate, and respond. The API lets the team's own tools do three things over HTTP: find each new Safety Case, read its flagged messages, and send the team's response.

The Safety Cases API is in beta and is part of the Compliance API. Her tooling would begin by listing cases at `/v1/compliance/review/cases`, replacing the manual check.